# Which Validate External Key request fits your setup?

The Claude API's Validate External Key call, which tests an External Key config against your KMS (key management service), has two forms. They differ in the URL and in the credential.

## If you call the Claude API directly

Use `api.anthropic.com` with an Anthropic API key:

```bash
curl https://api.anthropic.com/v1/organizations/external_keys/$EXTERNAL_KEY_ID/validate \
    -X POST \
    -H 'Content-Length: 0' \
    -H 'anthropic-version: 2026-10-21' \
    -H "Authorization: Bearer $ANTHROPIC_API_KEY"
```

## If you are on Google Cloud (Anthropic managed)

Use `claude.googleapis.com`, name your project in the URL, and authenticate with a gcloud application-default access token in place of the API key:

```bash
curl https://claude.googleapis.com/v1/projects/$ANTHROPIC_GOOGLE_CLOUD_PROJECT/locations/global/claudeOrganization/invoke/v1/organizations/external_keys/$EXTERNAL_KEY_ID/validate \
    -X POST \
    -H 'Content-Length: 0' \
    -H 'anthropic-version: 2026-10-21' \
    -H "Authorization: Bearer $(gcloud auth application-default print-access-token)"
```

The Google Cloud URL adds the prefix `/v1/projects/$ANTHROPIC_GOOGLE_CLOUD_PROJECT/locations/global/claudeOrganization/invoke` ahead of the usual path, and the token comes from `gcloud auth application-default print-access-token`.

## What the two forms share

Each request is a POST without a body, marked by `Content-Length: 0`. Each URL ends in `/v1/organizations/external_keys/$EXTERNAL_KEY_ID/validate`, where the variable supplies the path parameter `external_key_id`. That parameter is the External Key's ID, given as a string whose maximum length is 2048. Both commands also pass `anthropic-version: 2026-10-21`, although the endpoint treats the `anthropic-version` header as optional. Moving a script from one platform to the other means changing the host, the path prefix and the source of the bearer token.